`anthropic.claude-code` is the VS Code extension that comes as a customization of the `claude-code` Dev Container Feature. The feature, kept in the GitHub repository anthropics/devcontainer-features, installs the Claude Code CLI globally in a dev container. Under the heading "Customizations", its README has a "VS Code Extensions" list, and `anthropic.claude-code` is the only item in that list.